**Gates missed in the second `hillclimb` search**

`hillclimb`'s second tau2-bench retail search at Anthropic began from Claude Sonnet 5 at default effort with caching on, at $0.062 USD per task and 79.5% on held-out tasks. This Claude API skill command had set a 15% cost gate and an accuracy floor of 45 of 57 (78.9%). `low` effort, two prompt edits and the combination each scored 77.2% and saved 10% to 14%, failing both tests. About 19 evaluation runs and $120 USD later, nothing had been kept.